Teachers using a curriculum-mapping app click "Analyze all units" and then stare at a spinner. Behind it, an agent has launched many agents in phases in the background. The developer has been guessing at what is happening by searching the agent's text for words like "finished."

That background job is a dynamic workflow run in Claude Managed Agents, enabled with `multiagent: {type: "multiagent_20261001", workflows: {type: "enabled"}}`. The platform reports on these runs through `workflow_run.*` events, meaning events whose type begins with `workflow_run.`. The app can handle that family of events and drop the text matching.

The primary way to receive a session's output in real time is its event stream:

```
GET /v1/sessions/{id}/events/stream
```

This server-sent events (SSE) stream has no replay, so the app's handler needs a plan for reconnecting after a dropped connection.